**Q: Why does `content()` on a `BetaMessageParam` hand me an `Optional` now, and where did `_additionalProperties()` go? Claude Java SDK v3.**

Both follow from v3 (API version `2026-10-21`) making the message a union of one class per role.

In beta, a system message can have no content, so `content()` returns an `Optional<BetaMessageContentParam>` and you must handle the empty case. On the non-beta `MessageParam`, `content()` returns a plain `MessageContentParam`. The `role()` accessor doesn't change, so existing role checks keep working.

The underscore accessors `_role()`, `_content()`, and `_additionalProperties()` moved from the union to the class for each role. Get that class with `asUser()`, `asAssistant()`, or `asSystem()`, matching the message's role, and call the accessor there:

```java
// message is a user message
message.asUser()._additionalProperties();
```